**Aggregate metrics in `/claude-api hillclimb`**

An aggregate metric is one computed across eval cases instead of per result row, with inter-rep consistency (agreement between repeated runs) as an example. In the `/claude-api hillclimb` workflow for improving a Claude-powered app, such a metric still has to be on the record if it informs the recommended variant. It goes into `metrics.md` as a comparison table broken out per variant. The full report viewer, produced by `build-report.mjs`, renders that table. A prose description of the comparison does not satisfy the requirement.